**Floor layout with no `Aspect` line, and zones with no outline points. What gets drawn?**

Both gaps have a fallback in the claude-for-manufacturing plugin's floor layout contract. `Aspect` is the drawing's width divided by its height; if it is missing, `daily-production-report` uses the bounding box of all zones when it draws the floor view.

Outline points are optional and describe an irregular zone. They follow the zone's box in the `Zones` header line:

```
Name (x,y,w,h) [x1,y1 x2,y2 ...]
```

A zone that has no outline points is drawn as its box, so an entry such as `Cell A (0.03,0.06,0.44,0.40)` appears as that rectangle.